**After enabling previews in Claude Managed Agents, I see something called `event_start` in my logs. What is it telling me?**

It announces that an event you asked to preview has begun. On a Claude Managed Agents (beta) stream opened with `event_deltas[]`, each previewed event opens with an `event_start`, which holds the type and `id` of the upcoming event:

```json
{
  "type": "event_start",
  "event": {
    "type": "agent.message",
    "id": "sevt_01abc..."
  }
}
```

Read the nested object: `event.type` says what is coming (`agent.message` or `agent.thinking`), and `event.id` is the `id` of that upcoming event. Note the `id`, because for an `agent.message` the text deltas and the final buffered event will carry the same value.